**Keeping data across loads of an in-conversation app**

Data that has to survive, such as the outcome of a user pressing "Save," belongs on the developer's server and not only in the interface running inside the Claude conversation. The reason is reload behavior: each time the interface loads again, its starting point is the developer's HTML. This applies to MCP Apps in Claude, the interactive interfaces that appear alongside the dialogue, so their developers should plan server-side storage for whatever must be retained.